Claude Platform OAuth is a beta service from Anthropic through which people use their Claude account to approve what a developer's product asks for. It fits products whose users already use Claude. A developer might adopt it so that those users can sign up without creating a new password, or so that they can pay for usage through their own Claude organization.